The Open Targets Platform, according to its plugin listing in the Claude marketplace, is "a comprehensive tool that supports systematic identification and prioritisation of potential therapeutic drug targets." The listing also states how it works: the platform integrates publicly available datasets and uses them to build target-disease associations, meaning links between a drug target and a disease, and to score those associations.